Rosa runs finance operations for an online furniture shop that takes card payments through Checkout.com. Several times a week someone asks her why an order's payment looks odd, and she would like to work through those questions inside Claude.

The Claude marketplace on claude.com lists a Checkout.com plugin for this kind of work. Its listing sums up the purpose in one line: "Investigate, troubleshoot, and understand payment operations." Those three verbs cover what Rosa does when a payment question lands on her desk.

To get it, she opens the plugin's page at https://claude.com/marketplace/plugins/checkout-com and selects the "Add to Claude" link, which opens in a new tab.